**Our Claude Enterprise MCP tunnel was installed with a typo in the domain. Shouldn't setup have rejected it?**

No. The setup component of an MCP tunnel can't check the domain, so a mistyped one is accepted. Setup also stores the tunnel domain and the tunnel ID the first time it runs, and those stored values are what need correcting.

The fix in Claude Enterprise is a procedure whose steps must be followed in order. First, edit the wrong value without deploying it. Next, get credentials for the correct tunnel if the install needs them. Then deploy the correct value and test the tunnel with a tool call. The same procedure covers a wrong domain, a wrong ID, or both.